The D&B Hoovers connector for Claude has two tools whose names begin with "List," `ListReadTool` and `ListWriteTool`. Its Claude marketplace listing also names `EmailGenerationTool` and `ReportingTool`. These four are among the 24 tools of the connector, which brings D&B commercial intelligence into Claude for sales and revenue teams.